**Planning time for a full test run**

Before a lunchtime demo, Marguerite wants to know whether she can rerun her team's retrieval chatbot tests that morning. The July 2024 Claude Cookbook guide "Retrieval augmented generation" offers a benchmark. Its recorded end-to-end evaluation, which generates an answer and has a judge model grade it, covered 100 questions at roughly 6 seconds each. That run used Claude 3 Haiku for generation and Claude 3.5 Sonnet as judge. It printed running totals along the way:

```
Processed 20/100 questions. Current Accuracy: 0.6000
```

Lines like this let her follow accuracy before the run ends. The guide cautions that its evaluations mirror a production system and can take a while, and that a full run may hit rate limits depending on usage tier. If Marguerite needs to conserve tokens, it suggests skipping the full end-to-end evaluation.